**`claude login` and `claude logout` in Claude Code**

`claude login` and `claude logout` stopped starting a session in Claude Code 2.1.345 (December 10, 2026). Before that release, typing either one opened a session. After it, each pointed the user to the matching `auth` command: `claude login` pointed to `claude auth login`, and `claude logout` pointed to `claude auth logout`.

```
claude auth login
claude auth logout
```